The `environment.*` and `memory_store.*` webhook event types report lifecycle changes in Claude Managed Agents. There are four event types in the `environment.*` family and three in the `memory_store.*` family, announced on July 22, 2026. With them, an application can respond when an environment or a memory store goes through a lifecycle change, and it does not have to poll for that change.